**`ANTHROPIC_CUSTOM_MODEL_OPTION` in Claude Code**

`ANTHROPIC_CUSTOM_MODEL_OPTION` is an environment variable that adds a custom entry to the `/model` picker in Claude Code. It was introduced in version 2.1.78 on March 17, 2026. Two optional companion variables, formed by adding the suffixes `_NAME` and `_DESCRIPTION`, control how the entry is displayed:

```
ANTHROPIC_CUSTOM_MODEL_OPTION
ANTHROPIC_CUSTOM_MODEL_OPTION_NAME
ANTHROPIC_CUSTOM_MODEL_OPTION_DESCRIPTION
```